**Briefing: Sourcegraph's Reported Results with Claude for Work**

**Company.** Sourcegraph is a code intelligence software company, small in size and located in North America. It makes tools with which developers search, navigate and understand large codebases and automate changes across them. Open-source sustainability and community engagement are areas of focus.

**Basis for selection.** Anthropic's Claude Enterprise case study says Sourcegraph chose Claude to analyze community feedback because of its superior output quality, comprehension, consistency and reliability.

**Productivity.** According to the case study, much of the feedback process was automated with Claude. Employees could then spend their time on high-value tasks and act on insights quickly, and overall productivity increased.

**Product development.** The study reports that Claude created a feedback loop joining community input to product development.

**Regional feedback.** Claude's analysis let Sourcegraph identify and address regional performance feedback. The study says this produced more tailored solutions for the company's global user base and contributed to better customer satisfaction and retention through faster resolution of issues.

**Plans at the time of the study.** Sourcegraph intended to integrate Claude for Work further across its teams and workflows, to explore new AI capabilities and to strengthen its partnership with Anthropic. Justin Dorfman, the company's Open Source Community Manager, said Sourcegraph looked forward to pushing the limits of Claude 3.5 Sonnet. His aims were high-value action items for the product team and an improved chat-oriented programming experience for Sourcegraph customers.